A property-management tool lets an agent call a payments service from shell scripts. In the hosted prototype the secret was swapped in as requests left the sandbox. Now the developer is moving the sandbox onto company hardware and wants the same arrangement.

That prototype used a vault `environment_variable` credential. In a Claude Managed Agents `cloud` environment, the secret is substituted at Anthropic-managed egress, the point where outbound traffic leaves. A `self_hosted` environment sends sandbox traffic out through your own network, which leaves Anthropic nowhere to perform the substitution. This credential type is therefore not yet supported on self-hosted environments.

Two alternatives fit. The developer can use MCP credentials, if the payments service is reached through an MCP server. Otherwise, a host-side custom tool works: the agent calls a tool that the developer defines, and code on the host makes the authenticated payments request.